**Four Test connection failure labels in Inference hooks**

These results can come back when a Claude Enterprise organization tests its AI security server with **Test connection**:

| Result | Meaning |
| --- | --- |
| URL rejected | The URL failed a structural check; use `https://` on port 443. |
| Timeout | No verdict arrived within the timeout. |
| Non-200 status | The server replied with some status other than 200. |
| Unparseable response | The server replied, but its body isn't a valid verdict. |

Other labels exist for private addresses, transport problems and a missing signing secret.